Anthropic's Text Completions API expects its prompt to contain two turn markers, `\n\nHuman:` and `\n\nAssistant:`. A prompt that lacks these turns results in an API error. This behavior appears in the evaluation answers of the Claude Cookbook guide "Retrieval augmented generation" (July 2, 2024), where the generated answer and the reference answer agreed that the missing turns produce an error.